The balance sheet reference (ASC 210 / IAS 1) in the financial-statements skill of Anthropic's finance plugin says to distinguish current from non-current assets and liabilities. It defines current as expected to be realized, consumed or settled within 12 months, or within the operating cycle if that is longer. The reference also describes presenting assets in order of liquidity, with the most liquid first, as standard US practice.